**Why some assistant messages name no model**

A reviewer tallying replies in a Compliance API local session transcript (Claude Enterprise) will find assistant messages with no model attached. History asserted by the client and markers generated by the endpoint were not produced by a model, and the serving model is unknown for unavailable content. All of these have `provenance` set. User messages name no model either. Only assistant turns captured from the Claude API have a non-null value in the `model` field, which sits beside `role` (`user` or `assistant`) and the `content` array of `text`, `tool_use` and `tool_result` blocks.